**Five beliefs about Claude's preserved thinking that cause trouble**

On Claude API models with preserved thinking, such as Claude Opus 5.6 and Claude Sonnet 5.6, a change to what came before a `thinking` block can make that block invalid. The request then fails the prefix check and can get a 400 error.

*"A thinking block with no text is junk."* It is complete, because its `signature` carries the reasoning in encrypted form. Filter out all such blocks and Claude loses that reasoning; filter out some and the hole invalidates later thinking. A stream parser you wrote yourself can discard a block that never received text, whereas the stream helpers in the SDK keep it.

*"I can delete any thinking blocks I like."* Every block records its predecessor. Omitting the oldest blocks, the newest, or the whole set is allowed, at the price of that reasoning. Omitting blocks from the middle invalidates the ones that follow.

*"Good reasoning can be pasted into another chat."* Thinking does not transfer to a conversation whose history differs. Open that conversation with a summary.

*"Rolling back to the original prompt is always safe."* A running conversation's newest thinking was produced after the `system` and `tools` of its last successful request, so keep sending that version. An older version invalidates that thinking. Even a fix that makes your code append-only can count as a change. Safety changes still have to reach running conversations, appended as a `tool_removal` block or a system message.

*"Sending `"drop_block"` purges sensitive text."* The `thinking` and `redacted_thinking` blocks remain in your stored history, where each may repeat a secret, personal data or injected text, and you can neither read nor edit their contents. Delete them yourself. The conversation continues without that reasoning.